Someone who types `"50"` expecting a fifty-dollar cap on a Claude Managed Agents session gets a fifty-cent cap, because the value is read in cents; fifty dollars is `"5000"`, and $5 is `"500"`. Adding a decimal point does not fix the mistake, as `"25.00"` and similar forms are rejected. Zero and leading zeros are invalid too. These rules govern `max_list_cost.amount` in the session budget, an integer string chosen over a numeric type to keep float rounding out.

```json
{"type": "limit", "max_list_cost": {"amount": "5000", "currency": "USD"}}
```